**I figured `--use-stored-auth` only refreshes once the token has expired, so running two MCP Inspector CLI scripts in parallel is harmless. Right?**

Not quite. The Inspector's stored auth entry records no expiry, so `--use-stored-auth` exercises a stored refresh token on every run. If your authorization server issues rotating (single-use) refresh tokens, that opens two narrow failure windows:

1. Two concurrent invocations against the same state file can race for the refresh token.
2. A crash between a successful refresh and the write-back leaves the rotated token unsaved.

Your parallel scripts fall under the first case if they share a state file. Both failures are unlikely, and the recovery is the same for each: re-authorize in the MCP Inspector web client.